**Reinstalling the Claude app over an existing Slack install**

Reinstalling the Claude app on top of the existing install is the fix when Slack has revoked the app's authorization for a workspace and Claude Tag no longer reacts or replies to `@Claude` mentions in any channel or DM. The reinstall restores the lost authorization. It has one firm rule: leave the current install in place and do not uninstall it first. Uninstalling the app deletes the workspace's Claude data.